A manufacturing engineer hands over a drawing for a housing and asks for supplier prices. The drawing shows revision C, while the company's ERP system lists revision D. He expects a note of caution and a finished request.

With the `supplier-quote-request` skill in Claude for Manufacturing, he gets a block. The skill verifies the drawing revision against the ERP item master, the system's record of the part number, revision and current spec, and a mismatch is "a hard stop, not a warning." Claude is told to read the title block rather than the filename and to report both revisions with their sources without resolving the difference, because it is a controlled-document question with an owner.

The skill has one other hard stop. ITAR or export-controlled technical data blocks the request before the package is assembled, rather than before sending.